# Decision guide: which path the math-olympiad skill takes

The math-olympiad skill, from Anthropic's anthropics/claude-plugins-official repository, handles competition mathematics. Three questions settle what it does with a request.

**Does the request activate the skill?** Its description names the phrases "solve this IMO problem", "prove this olympiad inequality", "verify this competition proof", "find a counterexample" and "is this proof correct". It also covers any problem containing "IMO", "Putnam", "USAMO", "olympiad" or "competition math".

**What kind of problem is it?**

| Request | Approach | Verification |
| --- | --- | --- |
| AIME numeric answer | Best-of-N (several attempts), then majority vote | Answer check only |
| Olympiad proof (IMO/Putnam/USAMO) | Full workflow | 5-pass adversarial |
| "Is this proof correct?" | Skip to verification (step 4) | Adversarial plus spec-gaming |
| Full problem set | One full workflow per problem, compiled into a single PDF | Adversarial, per problem |
| "Simplify this proof" | Skip to presentation (step 8) | None listed |

Adversarial verification means that a fresh agent attacks the proof. With a full set, the solver workflows run in parallel on one verbatim prompt with different statements. Problems that pass have their proof in the PDF, and those that abstain show "No confident solution" with partial notes. Solving every problem inside one agent's context is ruled out, since each needs a thinking budget and a fresh-context verifier of its own.

**May the agents compute?** In the tight-budget workflow they may not: solvers and verifiers use thinking only. Computation is kept for the skill's deep mode, and it has bounds there too. A doubly-exponential recurrence cannot be computed past roughly n~30, so the instruction is to work mod 2^m.